# Wrong and Right: Three OpenTelemetry Slips with the Anthropic Python Client

Each pair below shows a mistake made while tracing Claude API calls with the Anthropic Python SDK, followed by its fix. In every snippet, `provider` is an OpenTelemetry `TracerProvider`, `trace` comes from `from opentelemetry import trace`, and `msgs` is `[{"role": "user", "content": "Hello, Claude"}]`.

## Registering the provider too late

A provider has to be registered ahead of the first call you want traced.

```python
# Wrong: registration comes after the call
client.messages.create(model="claude-opus-5-6", max_tokens=1024, messages=msgs)
trace.set_tracer_provider(provider)

# Right
trace.set_tracer_provider(provider)
client.messages.create(model="claude-opus-5-6", max_tokens=1024, messages=msgs)
```

## Flattening `content_mode`

Content recording is configured one level down, under `traces`. The `tracer_provider` key is the one that sits at the top of `open_telemetry`, and a single client can carry both settings.

```python
# Wrong
Anthropic(open_telemetry={"tracer_provider": provider, "content_mode": "content"})

# Right
Anthropic(open_telemetry={"tracer_provider": provider, "traces": {"content_mode": "content"}})
```

## Expecting `with_options()` to merge

When `open_telemetry` is passed to `client.with_options()`, the new dict takes the place of the old one entirely. A dict holding nothing but `conversation_id` therefore loses the `tracer_provider` and `traces` settings that the client was built with.

```python
# Wrong: tracer_provider and traces are dropped
client.with_options(open_telemetry={"conversation_id": "conv_42"})

# Right
client.with_options(open_telemetry={**client.open_telemetry, "conversation_id": "conv_42"})
```

The fix relies on `client.open_telemetry`, the attribute through which an existing client exposes its tracing configuration. Unpacking it with `**` copies every current setting into a fresh dict, and the key written after it is the only thing that changes.